The demand-draft skill in the claude-for-legal litigation-legal plugin begins by loading the intake file for the letter:

```
~/.claude/plugins/config/claude-for-legal/litigation-legal/demand-letters/[slug]/intake.md
```

It tells Claude to refuse if this file is missing, or, for material demands, if the intake's strategic block is empty. Next it loads the plugin's `CLAUDE.md` from `~/.claude/plugins/config/claude-for-legal/litigation-legal/`, which supplies demand-letter practice, house style and the seed-doc table.